`client.beta.sessions.events.send` and `client.beta.sessions.events.stream` share their first positional argument: the ID of a Claude Managed Agents (beta) session, a string that begins with `sesn_`. In the Python SDK, `stream` opens the session's event stream, and `send` additionally takes `events=[...]`, a list of event objects to deliver:

```python
session_id = "sesn_..."  # Replace with the session's ID

with client.beta.sessions.events.stream(session_id) as stream:
    client.beta.sessions.events.send(
        session_id,
        events=[
            {
                "type": "user.message",
                "content": [{"type": "text", "text": "Deploy main to staging."}],
            },
        ],
    )
```